Claude Data, formerly called Dashboards, is a Claude artifact type from Anthropic that connects to tools like Snowflake and Salesforce. It creates dashboards, visual data stories or narrated short videos. It can also use definitions that a company's data team certifies when producing them, a capability Anthropic marked as beta.